Two colleagues at a game studio report the same annoyance. Elif, a programmer, and Sam, a producer, both have Jira fully opened on their role, yet Claude keeps asking for approval.

On the Claude Enterprise plan, custom role connector permissions meet an extra layer in two products. Elif uses Claude Code, where Managed Settings policies and connector permissions combine by most-restrictive. A tool is callable without a prompt only when both allow it, so her administrator should check the Managed Settings policy.

Sam uses Claude Cowork, where write-capable connector tools pass through an additional gate: the organization setting named Allow "Always allow" for connector tools. It is off by default, and role grants can't override it. Even with the organization-wide tool policy and every role grant at "Always allow," Sam approves these tools per task until the setting is turned on.